**Someone on my team mentioned adding a "no-op detector" to our Claude agent eval. What is that, and is it worth the bother?**

It is a programmatic check for one specific failure: the agent claims success, but the workspace is unchanged. Picture a tool-using agent asked to update a config file that replies that the update is complete while the file is exactly as it started.

An eval of a Claude coding or tool-using agent should include one. Each case already runs in a throwaway checkout or container so that you can score what is left behind, and the detector flags cases where a reported success comes with no change there. It sits alongside the other end-state checks, such as hidden tests and diff scope.